A certificate and its fingerprint can be encrypted by different keys in a Claude Enterprise MCP tunnel. Certificate fingerprints fall under Anthropic's key, as do token names and connector URLs. The certificate authority (CA) certificate itself, along with the tunnel's name, is encrypted by the organization's own key if it was added while that key was active. This split applies to organizations that use customer-managed encryption keys.